**The "Customize" menu in Cowork**

"Customize" is a unified menu that Anthropic introduced in Cowork on February 24, 2026. It consolidates plugins, skills, and connectors so that admins can see and manage all of them in one place. From it, an admin can set up a plugin from a starter template or build one from scratch. Claude guides the setup by asking questions, using the answers to tailor skills, commands, and connectors (MCPs) to the company.